**Q: What's the back-and-forth cycle called in Claude Academy's small business AI course, and how does it run?**

It is the Description-Discernment loop, taught in Claude Academy's AI Fluency for Small Businesses course. Description is telling the model what you want, and Discernment is judging what it returns. The loop runs in four beats:

1. You describe what you want.
2. The model responds.
3. You discern which parts of the response are useful.
4. You describe again, more sharply than before.

The course presents this tight cycle as the way fluent AI use happens. The fourth step brings you back to the start, with a better prompt informed by what you just read.